Rakuten's feedback workflow for one of its products was described by Yusuke Kaji, General Manager of AI for Business, in a Q&A with Anthropic on Claude Managed Agents. An agent chatted with users to understand their needs and pain points, then created tickets. Another agent or human colleagues triaged them. When Rakuten decided to take a ticket on, the team worked with agents to finalize the PRD (product requirements document), wireframe or prototype, iterating quickly until its success criteria were met.